Removing Anthropic's IAM roles and role policies from a customer-held Enterprise Frontier Safeguards (EFS) setup on Amazon S3 is something Terraform permits, but deleting or replacing the bucket's configuration is not. A plan is rejected if it would destroy the bucket policy, the lifecycle or encryption configuration, versioning, ownership controls, the public access block or any of the four inventories. That refusal depends on their blocks remaining in the file; to stop managing them while keeping them, run `terraform state rm` on each first. The setting behind the difference is `prevent_destroy = true`.